"Building always-on agents," an Anthropic guide by William Hu dated November 13, 2026, recommends four types of content for the memory of an always-on agent, meaning an agent that works in brief runs across many sessions without direct supervision. The four types are user instructions, user notes, past messages, and task progress. User instructions cover how the agent should behave. The guide says to save them in their own file and load that file at the start of every run, since the user won't always be around to steer the agent.